**Rewind and API token confirmations in Claude Code on the web**

Rewind in a cloud session of Claude Code on the web asks for confirmation as of Claude Code 2.1.334. There is no Undo in a cloud session, and the confirmation includes a "Don't show again" option. The release added a second confirmation as well, shown before a scheduled task's API token is regenerated or deleted.